What counts as a resource when a folder is synced? A developer of a car-wash loyalty app asks this before pointing the `ant` CLI at `ops/`, which mixes Claude Managed Agents definitions with notes and scripts.

`ant apply` (version 2.18.0 or later) searches a directory at every depth and selects a file when any one of these tests holds:

- It has a top-level `type:` key.
- It sits directly in `agents/`, `environments/`, `memory_stores/`, `vaults/` or `deployments/`.
- Its name is, or starts with, `agent`, `environment`, `memory_store` or `deployment`.

Any directory that contains a `SKILL.md` is selected as well, as a skill. One match is enough, so a YAML file with a top-level `type:` qualifies wherever it lies under `ops/`. Running `ant apply --dry-run ops` prints the plan without changing anything, which lets the developer check the selection first.